`client.messages.batches.create` is the Anthropic Python SDK method that creates a Message Batch on the Message Batches API. Its `requests` argument takes a list of `Request` objects, each pairing a `custom_id` with `MessageCreateParamsNonStreaming` parameters. The two types come from different modules:

```python
import anthropic
from anthropic.types.message_create_params import MessageCreateParamsNonStreaming
from anthropic.types.messages.batch_create_params import Request

client = anthropic.Anthropic()

message_batch = client.messages.batches.create(
    requests=[
        Request(
            custom_id="my-first-request",
            params=MessageCreateParamsNonStreaming(
                model="claude-opus-5-6",
                max_tokens=1024,
                messages=[{"role": "user", "content": "Hello, world"}],
            ),
        ),
    ]
)

print(message_batch)
```